A lab that already pays for Claude Team can move its existing plan to research pricing of $0 per user per month for Standard seats and $15 per user per month for Premium seats. The person who manages that Team plan can do so only after their eligibility has been verified, so verification comes before any price change. This discount, which lasts 12 months and is offered to a limited number of verified research groups, is called the Claude Team plan for scientists.